**What do `service_tier` and `time_bucket_width` have to do with estimating Claude batch savings?**

They expose a split that a usage profile grouped by model hides. Batch processing saves money only on standard-tier Claude API traffic that nobody is waiting on, and per-model totals mix that traffic with the kind that can't wait. Grouping usage data by `service_tier` shows what already runs as batch, so you can exclude it. A finer `time_bucket_width` makes scheduled spikes visible, which point to jobs that might tolerate delay. The third step is a conversation: ask the application's owner which traffic can actually wait. With those three inputs, take 50% of the qualifying standard-tier spend as the savings ceiling, after confirming the discount on the Pricing page.